**Which differences between old and new output get reported**

When legacy and modernized outputs disagree, the difference is reported as a finding, and editing an output by hand to remove it is forbidden. There are two narrow allowances. Content that legitimately varies may be masked, with a stated reason and ideally a single regex instead of listed byte ranges. Runtime-generated text, an exception message for example, is not the product's output, so it is either masked or reduced to its class. Claude receives these instructions from `modernize-verify`, the verification command of the Code Modernization plugin.